**Q: What does the base case in the returns-analysis skill report, and does it explain where the return comes from?**

Step two of the returns-analysis skill in Anthropic's anthropics/financial-services repository has Claude fill in a table of nine metrics for the private equity deal: entry EV (enterprise value), equity invested, exit EBITDA, exit EV, net debt at exit, exit equity value, MOIC (multiple on invested capital), IRR (internal rate of return) and cash-on-cash.

It does break down the sources of return. The same step calls for a returns waterfall with four components: the EBITDA growth contribution, the contribution from multiple expansion or contraction, the debt paydown contribution, and the drag from fees and expenses.